**`k=ecdsap384` needs an explicit `--algorithm`**

`k=ecdsap384` in a published proof record declares that the domain's public key uses the `ecdsap384` algorithm. Such a record looks like `v=MCPv1; k=ecdsap384; p=...`. Since the `--algorithm` flag of `mcp-publisher` defaults to `ed25519`, a login against this record must set `--algorithm` to `ecdsap384`. Leaving the flag out of `mcp-publisher login dns` or `mcp-publisher login http` keeps the Ed25519 default, and the official MCP Registry, currently in preview, fails the verification because the two algorithms differ.